Five minutes is the scale of a Check for Understanding (CFU): a quick read of where a math class stands, kept small deliberately and not meant as an assessment event. Its responses are examined for what they show and receive no score. A request for a numbered quiz, a test, a practice set or a bare answer key therefore asks for something else. This boundary comes from `k12-check-for-understanding`, Anthropic's skill for building CFUs in the anthropics/k12-teacher-skills repository.